`client.beta.agents` leads to agents, and `client.beta.sessions` leads to sessions, in the beta Claude Managed Agents support of Anthropic's Ruby, Python and TypeScript SDKs. All three languages spell the two paths identically, in lowercase with dots:

```
client.beta.agents
client.beta.sessions
```

The repositories for these SDKs are `anthropic-sdk-ruby`, `anthropic-sdk-python` and `anthropic-sdk-typescript`, each under `github.com/anthropics/`.